Working on an entire codebase with Claude, supplying more context, and protecting data and team members were needs Anthropic addressed together on September 10, 2024. A native GitHub integration covered whole codebases. An expanded 500K context window and more usage capacity covered scale. Enterprise-grade security features such as SSO (single sign-on), role-based permissions and admin tooling covered protection. Anthropic offered all of these in one plan, named Claude Enterprise.